**`activeCycle` on a Linear team**

`activeCycle` is the field on `team` that returns a team's running cycle in the Linear GraphQL API. Its companion, `cycles(filter, first)`, lists that team's cycles. The linear-api skill reference in Anthropic's claude-tag-plugins repository warns that `currentCycle` and `previousCycle` do not exist, so neither name can be used as a cycle accessor on a team.

```graphql
team { activeCycle cycles(filter, first) }
```